Every Monday, Aisha checks the ads for her yoga studio and feels she ought to adjust something. This week the numbers look a little soft, and she wonders whether to cut spending.

The ad-manager skill in Anthropic's small-business plugin answers with thresholds in its Change Playbook. A budget should be decreased when cost per result is 40%+ worse than the trailing average, or when frequency (how often the same person sees the ad) is above 4 with falling CTR, the click-through rate. A budget should be left alone when the campaign is under the minimum volumes listed in `diagnostics.md`, another file of the skill.

A slightly soft week that meets neither trigger gives Aisha no reason to cut. The playbook states, "Most weeks, the right answer is no change." If a decrease is warranted, it still needs her approval before Claude makes it.